Tomás, a freelance web developer, was hardening a client's login page when Claude Code asked whether it should switch models automatically from now on. He dismissed the question. Days later it came back, and he wondered why it hadn't remembered.

That question can appear the first time a request flagged by a safety classifier would move an interactive session to a fallback model. Claude Code asks only when `switchModelsOnFlag` isn't set, and it stores the answer under that key in user settings. Choosing to stay on the current model saves `false`, which equals the **Ask each time** choice for **Switch models when a message is flagged** in `/config`.

Dismissing is different: Claude Code saves nothing and asks again the next time a flagged request would switch models. To stop the question from returning, Tomás answers it or sets the key himself.